**Fixing a program that breaks under a Claude Code sandboxing policy**

A program your teams depend on may fail once an organization requires Bash sandboxing in Claude Code, which restricts file writes and network hosts for Claude's shell commands. Administrators catch these failures early by trying the policy on a single test computer for each platform with their teams' own programs, among them any that write to the macOS Keychain. The fix belongs in managed settings: add the setting that corresponds to the program's error. The place to match an error to its setting is the guide titled Troubleshoot Bash sandboxing.